**Worked example: embedding an eslint check in a Claude Code skill**

In Claude Code, a skill is a markdown file kept under `.claude/skills/`, and a verification loop is a cycle in which Claude checks its own work and attempts to fix what fails. An *embedded* loop fires automatically as part of the skill that produces the work. Delba de Oliveira's July 22, 2026 article "Building verification loops in Claude Code with skills" demonstrates the pattern with `.claude/skills/scaffold-component/SKILL.md`, excerpted here:

```
allowed-tools: [Read, Write, Edit, Bash, Glob]
---

# Scaffold a new React component

Given a component name (PascalCase), create the following under `src/components/<Name>/`:

1. `<Name>.tsx`: function component with a typed props interface and a default export.
2. `<Name>.test.tsx`: React Testing Library test that renders the component and asserts it mounts without throwing.
3. `index.ts`: re-export the default and any named exports.
```

**The embed.** One instruction appended to the end of the body adds the check:

```
After creating the component file, run eslint on it and
address any errors before reporting completion.
```

**The test.** Invoke the skill on a fresh task, such as a request for a new component, and confirm that the eslint step runs as part of the output. A missing step means that the skill's description or its earlier instructions aren't pulling the appended check in.

**The precondition.** This edit is possible only when the SKILL.md file is yours to change: either you wrote the skill, or it is installed at project level under your control. Built-in skills are off-limits, as are plugin-managed skills of the kind that get overwritten on update. For those, de Oliveira says to chain instead, meaning that one skill calls another when it ends.